A Claude Managed Agents session run lasts longer than the timeout on a webhook delivery. This matters to a self-hosted worker that wakes on `session.status_run_started`, since draining the work queue includes servicing those runs, and a handler that waits for it holds its response past the timeout. Send the acknowledgement without waiting and move the queue processing into background work. In code terms, the rule is to avoid `await` on the drain in the HTTP handler; Python uses `asyncio.create_task` instead.